A person speaks one way to a friend, another way to a CEO and a third way to a large audience. The Brand Voice plugin, built by Tribe AI for Claude Cowork, applies that comparison to brands: formality, energy and technical depth shift to fit the context of the moment. The plugin's enforcement model names this adaptable layer tone, meaning HOW the brand speaks.